Three connected buckets labeled "test", "test2" and "new" are confusing everyone who works on a hotel group's concierge assistant. An engineer wants to look them over, rename the useful ones and remove the unused entry.

Each entry is a storage destination for Enterprise Frontier Safeguards (EFS), a beta feature of Claude Platform on AWS. If her IAM policy is custom, it allows these `aws-external-anthropic` actions on `Resource: "*"`:

| Task | Action |
| --- | --- |
| See every destination | `ListAccountExternalStorages` |
| Open one | `GetAccountExternalStorage` |
| Change its display name | `UpdateAccountExternalStorage` |
| Delete it | `DeregisterAccountExternalStorage` |

Deleting a destination leaves the S3 bucket itself in place. One limit applies to her cleanup: once a workspace uses a bucket, the bucket is tied to the organization and its storage destination can't be deleted.